**Q: I'm new to this. I pay for Claude Pro and sometimes chat with a model that isn't one of the Fable, Opus or Sonnet versions people talk about. How much text can it actually take in?**

It can most likely take in about 500 pages of text or more. When you chat with Claude on a paid plan (Pro, Max, Ultra, Team or Enterprise), the default context window is 200K, which means Claude can ingest 200K+ tokens, the units in which context is measured.

Twelve models are exceptions with larger chat windows of 500K or 1M tokens: Claude Fable 5.2, 5.1 and 5; Claude Opus 5.5, 5, 4.8, 4.7 and 4.6; Claude Sonnet 5.5, 5 and 4.6; and Claude Haiku 5.5. Any model outside that group has the 200K window in chat.